A business with USD 40,000 in orders this week and a two-day payout delay has a very different 30-day picture than one on a weekly settlement cycle. A forecast built on order dates misses this and is too optimistic by exactly the settlement lag. Because online sales are often a commerce business's biggest inflow, Claude is directed to model when payouts land, using orders, payouts and the payout schedule. The example and the rule come from the Shopify guidance in cash-flow-snapshot, a skill in Anthropic's small-business plugin.